**Three terms to keep apart: group, group member, custom role**

Claude Enterprise (claude.ai) organizations have three related resources in Anthropic's Admin API that Claude Console (Claude Platform) organizations lack. Both organization types call the very same member and invite endpoints, but groups and custom roles exist on the Enterprise side alone.

**Group.** A group collects people in the enterprise and can have custom roles attached to it. Its paths start with `/v1/organizations/rbac_groups`.

- `GET` on that collection, or on `/{rbac_group_id}` beneath it, returns groups along with the custom roles attached to each.
- `POST` on the collection creates a group.
- `POST` on `/{rbac_group_id}` renames the group.
- `DELETE` on `/{rbac_group_id}` deletes it.

**Group member.** Membership is a resource nested under the group. `GET /v1/organizations/rbac_groups/{rbac_group_id}/members` shows who belongs, and a `POST` to that path adds someone. Taking a person out means naming both IDs: `DELETE /v1/organizations/rbac_groups/{rbac_group_id}/members/{user_id}`.

**Custom role.** A custom role grants permissions. The API lists roles at `GET /v1/organizations/rbac_roles`, fetches one at `GET /v1/organizations/rbac_roles/{rbac_role_id}`, and shows what it grants at `GET /v1/organizations/rbac_roles/{rbac_role_id}/permissions`. All three are reads.

The three resources differ in what code can change. Groups and their membership are writable through the API. Custom roles are read-only, and so is the attachment between a role and a group: a group read shows which roles are attached, yet no call adds or removes one. Both are maintained in claude.ai organization settings (https://claude.ai/admin-settings). A script can therefore create a group and fill it with people, while attaching a role to that group is a step done in settings.